**Q: I run recruiting for a small team, and I assumed the BrightHire plugin for Claude only deals with what happens after an interview, like notes and recaps. Is that the whole picture?**

No, it covers more than that. According to its Claude marketplace listing, BrightHire does retrieve and analyze AI-generated notes and post-interview summaries, but it also handles material you would use beforehand. That includes scheduled interview context and prep materials, structured interview guides with questions and competencies, and job descriptions for open positions. So the hiring data that the listing describes spans both preparation for an interview and the record of it afterward.